**Q: I've reached the part of our protocol on departures from the plan. What does the template used by Anthropic's clinical-trial-protocol skill expect me to put there?**

Section 10.1.10, "Protocol Deviations," of `FDA-Clinical-Protocol-Template.md` (in the clinical-trial-protocol skill of the anthropics/healthcare repository) asks for a description of the plans for detecting, reviewing and reporting deviations from the protocol. It also asks for a statement that deviations are not allowed, unless such a statement is already included in the investigator agreement. Describing provisions for approving deviations is optional: the template says these "can be described." These instructions appear in italics in the template and are meant to be deleted from the finished protocol.